Everything behind a food bank's volunteer-scheduling assistant is declared in the repository except its Claude API vault. Wanjiru copies an environment file as a starting point, keeping `name` and `description`, on a machine that runs CLI version 1.31.0.

Two things need to change before the `ant apply` command can manage the vault. The first is the fields: a vault file is a YAML file in `vaults/` whose only fields are `display_name` and, optionally, `metadata`. The copied `name` and `description` don't belong. A minimal `vaults/scheduling.yaml` is one line:

```yaml
display_name: Volunteer scheduling
```

The second is the CLI version. `ant apply` itself requires 1.30.0 or later, which is why her other files already work, but vault files need 1.34.0 or later. Once the CLI is upgraded, she can run:

```bash
ant apply vaults/scheduling.yaml
```